**Requirements for an internal wrapper around the Claude Admin API: authentication**

Our wrapper sends raw HTTP requests to the Admin API, which manages a Claude organization's members, workspaces, invites and API keys. These requirements cover how it attaches credentials for a Claude Console organization.

**R1. Accept three credential types.** They are a Console Admin API key (prefix `sk-ant-admin...`), an access token with the `org:admin` scope, and a personal or service account key.

**R2. Place each credential in a valid header.** An access token belongs in `authorization: Bearer`. Each kind of key may travel in `x-api-key` or in `authorization: Bearer`. Since the bearer header suits all three, the wrapper uses it throughout.

**R3. Document the limits of personal and service account keys.** The key has to be scoped to the organization before the Admin API accepts it. Its permissions are those of the linked account, so two such keys may not be able to do the same things.

**R4. Refuse keys for token-only resources.** The endpoints for service accounts, federation issuers and federation rules take an `org:admin` access token and nothing else. The wrapper rejects a key for these calls before sending a request.

**R5. Warn on sensitive actions.** In a Console organization, sensitive actions such as inviting a member also accept only the token by default. The wrapper logs a warning when a caller supplies a key for an invite.

**R6. Never depend on an interactive login in pipelines.** When the wrapper runs in CI or any other non-interactive workload, its `org:admin` token is minted with Workload Identity Federation (WIF). The `ant auth login` command is for a person at a terminal.